A federation issuer, a service account and a federation rule are the Anthropic resources behind GitHub Actions access to the Claude API through Workload Identity Federation. One guided flow in the Claude Console creates the set, provided that your Anthropic organization permits you to create each of the three. Go to `platform.claude.com/keys/workload-identity`, which is the Workload identity page. Click **Connect workload** there, and then select the tile labeled **GitHub Actions**.